**The cache write charged when Claude Code fast mode is enabled**

Fast mode and standard speed maintain separate caches in Claude Code. Because of this, the first time fast mode is turned on in a conversation, everything in that conversation so far is billed as a cache write at fast mode pricing. The earlier it happens, the smaller the charge. Every later switch between the two speeds bills some or all of the conversation once more, so enabling fast mode at the start of a session is the most cost-efficient approach.